Hassan is patching a deployment script at a game studio. It already requests a replacement credential for an MCP tunnel, but it saves the wrong piece of the reply, and restarted connectors never receive the working secret.

The Claude Admin API endpoint `POST /v1/organizations/tunnels/{tunnel_id}/rotate_token` returns a `BetaOrganizationTunnelToken` object. An example 200 response looks like this:

```json
{
  "id": "ttkn_bb97000eaec162831399ca9b6684a4fdf5be49ace5683057b017aab5c87e19e0",
  "tunnel_token": "eyJhIjoiRVhBTVBMRSIsInQiOiJFWEFNUExFIiwicyI6IkVYQU1QTEUifQ==",
  "type": "tunnel_token"
}
```

His script was storing `id`, the string that begins with `ttkn_`. The fresh token value is in `tunnel_token`, and that is what a connector restarted after rotation must use. The `type` field happens to contain the text `tunnel_token` as well, so Hassan should read the field by its key name.

Rotate Tunnel Token is deprecated, superseded by `/v1/tunnels` on the Claude API, and will be removed after a migration window.